**Does the Anthropic Python SDK retry failed requests, or do I need my own retry loop?**

It retries on its own. Out of the box, the Anthropic Python SDK repeats a failed request up to two more times, so one call can produce three attempts in total. Only certain failures qualify:

- connection errors
- timeouts
- 408 Request Timeout
- 409 Conflict
- 429 Too Many Requests
- 5xx server errors

No setup is needed for this behavior: a plain `Anthropic()` client already has it. Before you wrap `client.messages.create()` in a retry loop, keep in mind that each call inside your loop may already be making three attempts.